Chen, an IT lead at a media agency, deployed a new proxy address for local Code tab sessions in Claude Desktop. Soon a developer complains that an MCP server running on her own laptop at `http://localhost` is unreachable, and another can't reach a host that the proxy auto-config (PAC) file normally sends direct.

The `NO_PROXY` value in the `env` block of Claude Code's managed settings (Claude Desktop v1.44121.0 or later) has to name every host that must bypass the proxy, including those the PAC file sends direct. Whenever a proxy address is deployed, the list should keep `localhost`, `127.0.0.1`, `::1`, and `.local`, so that local requests bypass the proxy:

```json
"NO_PROXY": "localhost,127.0.0.1,::1,.local,git.example.com"
```

After Chen redeploys, developers quit and reopen Claude Desktop and start a new local session.